**Email-triggered and scheduled listeners compared**

Listeners in the email-agent demo (part of Anthropic's claude-agent-sdk-demos repository) are TypeScript files that export a `config` and a `handler`. The listener-creator skill describes listeners that respond to an email and listeners that run at a set time. A newsletter archiver and a daily summary show the difference.

| | Newsletter archiver | Daily summary |
|---|---|---|
| Pattern | Auto-Archive | Scheduled |
| Steps | Basic filter, archive, mark as read, optional notify | Run at a specific time, query emails, analyze, send a summary |
| Handler's first argument | `email: Email` | `data: { timestamp: Date }` |
| Types imported from `"../types"` | `ListenerConfig`, `Email`, `ListenerContext` | `ListenerConfig`, `ListenerContext` |

The three-type import in the first column also serves listeners for the labeled event.

Scheduled listeners suit time-based work such as daily summaries or weekly reports. They set `event: "scheduled_time"` and receive a timestamp where other handlers receive an email:

```typescript
import type { ListenerConfig, ListenerContext } from "../types";

export const config: ListenerConfig = {
  id: "daily_summary",
  name: "Daily Email Summary",
  enabled: true,
  event: "scheduled_time"
};

export async function handler(
  data: { timestamp: Date },
  context: ListenerContext
): Promise<void> {
  await context.notify("Good morning! Your daily summary...");
}
```

Nothing in this file says when it runs. The cron schedule has to be configured separately, in the scheduler, outside the listener file.

For fuller detail on either kind, the skill points to `LISTENERS_SPEC.md` in the project root. That specification covers all event types, complete type definitions, the ListenersManager implementation, advanced examples and error handling patterns.